To learn who published a Claude Code artifact, who shared it, or who deleted it, an organization on an Enterprise plan queries the Activity Feed of the Compliance API. An artifact is a live web page published from a session to claude.ai. Finding the right filter values takes one lookup: open the Activity Feed reference, expand `activity_types`, and pick out the names with `artifact` in them.